**The token counting endpoint**

The Claude API's token counting endpoint returns the exact input token count for a request without running inference. With that number, an application can gate, truncate or reject an oversize payload before paying to process it. In the Anthropic Python SDK the call looks like this, with `MODEL` as your model ID:

```python
count = client.messages.count_tokens(
    model=MODEL,
    messages=[{"role": "user", "content": payload}],
).input_tokens
```

It rejects server tools such as the tool search tool. For requests with those tools, read the billed input from the `usage` of a `max_tokens=1` request.